**Why Lambda and ECS calls can still go through**

AWS Lambda calls and most ECS calls can pass through the self-hosted Agent Proxy for Claude Code even though call blocking is turned on. They belong to the calls that manage VMs or deploy or run code, and some of those remain unblocked depending on which types are listed. The deciding factor is whether the comma-separated value of `SELF_HOSTED_AGENT_PROXY_BLOCK_DANGEROUS_CLOUD_CALLS` includes the `read-only` type. A list like the following omits it:

```
SELF_HOSTED_AGENT_PROXY_BLOCK_DANGEROUS_CLOUD_CALLS=secrets,credentials
```

Because blocking is best effort, restrict the proxy identity's AWS permissions before allowing those hosts.